**What Outcomes replaces**

Outcomes, in the Claude Managed Agents beta, takes over the manual review loop in which a person reads an agent's output, notices what is off and prompts again. Its target is work that appears finished but has flaws on closer reading. In a cited research brief, those flaws include a topic that gets only thin coverage, a quote that drifts from its source, and a citation that leans on a press release where the original filing belongs. A grader agent checks for them against a rubric you write.